The Mercury plugin for Claude, which links a Mercury account to Claude, has tools for recipients, cards, credit and invoices. Its recipient tools are getRecipients and getRecipient. Its card and credit tools are listCards, getCard, getAccountCards and listCredit. Its invoice tools are listInvoices and getInvoice. Each of these names appears in the tool list on the plugin's Claude marketplace page.